**Q: Our Claude Desktop settings come from the Admin Console. Should Auto mode rules go there or in the MDM profile?**

Put them in the Admin Console. The notes for Claude Desktop v6.28899.2 (2026-11-19) said that where a configuration server or the Admin Console sends your settings, both new keys belong there: `autoModeRules`, which holds Auto mode rules, and the Beta key `sshHostSandboxUnavailable`, which covers a sandbox that cannot start on an SSH host. If you place them in a device profile instead, they are dropped once the served settings apply.

Older versions tolerate this route: they skip a key they do not know in served settings or in a local configuration file, and they apply the rest.